# Worked example: reworking a prompt with vim keys in Claude Code

A developer has vim editor mode turned on in Claude Code (`/config` → Editor mode) and has typed this draft:

```text
Rename the flag "verbose" in parser.py
todo keep the old name
as an alias
update the tests
```

She presses `Esc` to reach NORMAL mode and edits in four steps.

1. **Replace the quoted text.** With the cursor inside the quotes she uses `ci"`, which joins the change operator to a text object. Text objects come in inner (`i`) and around (`a`) forms for `w` (word), `W` (whitespace-delimited WORD), `"`, `'`, `(`, `[` and `{`, and they work with operators such as `d`, `c` and `y`.
2. **Uppercase a word.** Back in NORMAL mode on `todo`, she presses `v` to start a character-wise selection, `iw` to select the word, and `U` to uppercase it. In visual mode `u` lowercases and `~` toggles case.
3. **Merge two lines.** `V` begins a line-wise selection, the motion `j` extends it downward, and `J` joins the selected lines. NORMAL mode has its own `J` for joining lines.
4. **Duplicate and indent.** On the last line, `yy` (or `Y`) yanks the line, `p` pastes after the cursor, and `>>` indents. `P` would paste before the cursor and `<<` would dedent. For smaller copies there are `yw`, `ye` and `yb`. In NORMAL mode `u` undoes and `.` repeats the last change.

Other operators act directly on a selection: `d` or `x` deletes it, `y` yanks it, `c` or `s` changes it, `p` or `P` swaps in the register contents, and `r{char}` overwrites every selected character. `>` and `<` indent or dedent the selected lines, and `o` swaps cursor and anchor. Pressing `v` or `V` while selecting toggles between the two kinds or exits. Claude Code has no block-wise `Ctrl+V` selection.